`client.messages.with_raw_response.create(...)` on an async client of the `anthropic` Python SDK 1.x is awaited, and so are the later calls that read the body. Headers remain a plain lookup. The 0.x form read `raw.text` as an attribute and called `raw.parse()` with no `await`.

```python
# Before (0.x, async client)
raw = await client.messages.with_raw_response.create(...)
print(raw.headers["request-id"], raw.text)
message = raw.parse()

# After (1.x)
raw = await client.messages.with_raw_response.create(...)
print(raw.headers["request-id"], await raw.text())
message = await raw.parse()
```